A new semester has begun, and a student's study assistant still knows only last term's courses. He has also moved his bar exam date. The law-student plugin in Anthropic's claude-for-legal repository lets him change anything he answered during setup, in three ways. For a quick change, he can edit the plain text file at `~/.claude/plugins/config/claude-for-legal/law-student/CLAUDE.md` directly. The other two are commands, the first for a full re-interview and the second to re-check what is connected:

```
/law-student:cold-start-interview --redo
/law-student:cold-start-interview --check-integrations
```

According to the cold-start-interview skill, students most commonly tweak three things later: the class list, the bar jurisdiction or exam date, and the learning-style default. That default is either drill-me (questions and pushback) or explain-to-me (explanation first, then questions).